**I'm new to MCP and keep seeing Tasks called an "extension". Is it meant to stay an add-on forever?**

No. Tasks is the Model Context Protocol's (MCP) foundation for durable asynchronous execution, and it is defined as the extension `io.modelcontextprotocol/tasks`. The MCP Tasks and Events Working Group counts it as a criterion of its own success that Tasks becomes fully stabilized, based on implementation feedback, and is promoted from an extension into the core MCP protocol. This is a goal and not a finished step: the group's charter marks the stabilization and promotion work as In Progress.